**Where does the effort cap go?**

*I was going to add `maxEffort` next to `defaultModelEffort` at the top of our Claude Desktop on third-party (3P) config to limit effort for everyone. Is that the place?*

No. The cap belongs to each model, so `maxEffort` goes inside that model's object entry in `inferenceModels`, the list of models that the picker offers:

```json
{
  "inferenceModels": [
    { "name": "claude-sonnet-5", "maxEffort": "high" },
    { "name": "claude-opus-5", "maxEffort": "high" }
  ]
}
```

With both entries capped this way, the **Effort** control shows low, medium, and high for Claude Sonnet 5 and for Claude Opus 5. An entry can be a plain ID string or an object, so turn a string entry into an object with `name` when you want to cap it.